Aggregation appears twice in one Claude plugin's tool list, as `aggregate` and `aggregate-db`, while indexes and schemas appear as `collection-indexes` and `collection-schema`. The same list has an entry for alerts, `atlas-list-alerts`, and one for a sample dataset, `atlas-load-sample-dataset`. These tools are part of MongoDB Atlas, the Claude marketplace plugin for managing Atlas resources and for reading and writing cluster data.